`files_past_cutoff` on Claude Code's `claude_code.retention_sweep` OpenTelemetry event (v2.1.227 or later) counts files older than the retention period that the cleanup sweep failed to delete, for example because of a permission error or a file held open. It also includes every stale folder found under `skills/synced/` or `plugins/synced/`, whether or not the sweep moved it to the trash. Setting those folders aside, a value above zero means files outlived the retention period. Zero doesn't prove the opposite: a failed removal of a whole directory goes to `error_count`, which tallies errors met while listing or deleting files.